**Auto-loading skills from GitHub and budgeting sessions in PHP**

Loading skills automatically from GitHub, pinning the inference location and setting budgets on sessions all became supported in Anthropic's PHP library on 2026-08-06. Advisor tool support was named alongside them, although a beta advisor tool dated back to 2026-04-09 and version 0.13.0. The August release that grouped these four capabilities was Anthropic PHP SDK version 0.41.0.